Each uploaded model at a 3D-printing quote service gets analyzed by an agent inside its own short-lived sandbox. The developer reused the queue-watching command as the sandbox's startup command, and then realized that a sandbox meant for one customer's file would go looking for other jobs.

For self-hosted Claude Managed Agents (beta, header `managed-agents-2026-04-01`), the `ant` CLI separates these two roles:

- `ant beta:worker poll` claims work items from the environment's queue.
- `ant beta:worker run` handles one session that has already been claimed, then exits.

A per-session sandbox, meaning one sandbox created for a single agent session, should use the second command as its entrypoint:

```bash
ant beta:worker run
```

Claiming stays outside the sandbox with `ant beta:worker poll`, whose `--on-work` script can start the sandbox. Since `ant beta:worker run` exits after its single session, the process matches the lifetime of one quote.